The maintainer of an open-source starter kit for chatbots fills in a README row for each Claude capability that the kit demonstrates. The newest demo has Claude Fable 5.1 fetch train timetables from a script instead of one lookup per turn, and the row's HIPAA column is still blank.

That demo uses programmatic tool calling, in which Claude writes code that calls your tools inside a code execution container. Its HIPAA status is "Not eligible." The status applies to the `/v1/messages` endpoint when the request uses the `code_execution` tool, and programmatic tool calling always needs that tool, at version `code_execution_20260120` or later.

The maintainer writes "Not eligible" in the HIPAA column. The neighboring column for zero data retention gets the same value, because the feature runs on code execution containers whose data is retained for up to 30 days.